**Memo to a new teammate: when our Claude code has one loop and when it has two**

You will find two streaming shapes in our TypeScript services that call the Claude API, and the count of `for await` loops tells you which one you are reading.

One loop means a plain message stream. `client.messages.stream` takes a model, `max_tokens` and the messages, and its result is iterated for events. We write `event.delta.text` when the event is a `content_block_delta` and its `delta.type` is `text_delta`:

```typescript
const stream = client.messages.stream({
  model: "claude-opus-5-6",
  max_tokens: 64000,
  messages: [{ role: "user", content: "Write a story" }],
});
for await (const event of stream) {
  if (event.type === "content_block_delta" && event.delta.type === "text_delta") {
    process.stdout.write(event.delta.text);
  }
}
```

Two loops mean the tool runner, the beta SDK helper that carries a conversation through tool calls. Its outer loop steps through the runner's iterations, each of which is a message. Its inner loop processes the stream events of the current iteration:

```typescript
const runner = client.beta.messages.toolRunner({
  model: "claude-opus-5-6",
  max_tokens: 64000,
  tools: [getWeather],
  messages: [{ role: "user", content: "What's the weather in Paris and London?" }],
  stream: true,
});
for await (const messageStream of runner) {
  for await (const event of messageStream) {
    if (event.type === "content_block_delta" && event.delta.type === "text_delta") {
      process.stdout.write(event.delta.text);
    }
  }
}
```

Here `getWeather` is a tool defined with `betaZodTool`. When you add streaming to a tool-using flow, set two things: `stream: true` on the runner and `eager_input_streaming: true` on the tool. The text check is identical in both shapes, and the only difference is that the runner version sits one level deeper.